The price list for Claude Fable 5 has five per-token lines, each quoted per million tokens (MTok):

| Item | Price |
| :---- | :---- |
| Input | $10 / MTok |
| Output | $50 / MTok |
| 5-minute cache write | $12.50 / MTok |
| 1-hour cache write | $20 / MTok |
| Cache read | $1 / MTok |

A sixth line covers the Batch API, which gives Claude Fable 5 requests a 50% discount on input and output.